The `AskUserQuestion` tool accepts several decisions in a single call, each one a question with concrete options, and it appends a free-text option automatically. Writing an "Other" option by hand is therefore unnecessary. The claude-api skill's `latency-optimize` workflow, which shortens waits in Claude API applications, uses the tool for choices such as the cost limit. There each question gets two to four options, with the recommended one listed first and labelled "(Recommended)"; the workflow's restrictions questions use "(Default)" as the label.